# Worked Example: An MCP Server Connects, Then Disconnects

A coding agent runs on Claude Fable 5.2 through the Claude API. The model has preserved thinking, so the API verifies each returned `thinking` block against the `system` prompt, `tools` and earlier messages. The agent must add and withdraw an issue-tracker tool without editing anything already sent.

**Turns 1 to 5.** The issue-tracker MCP server is not connected, so its tool does not appear in `tools`. A tool awaiting a plugin or a mid-session permission grant would be handled identically, as would the not-yet-enabled entries of a large catalogue.

**Turn 6: the server connects.** The application appends the tool to `tools` with `defer_loading: true` and announces it with a `tool_addition` block inside an appended `role: "system"` message, using the beta `mid-conversation-tool-changes-2026-07-01`. Earlier thinking stays valid because an unreferenced deferred tool is outside the prefix that the API compares. Appending it as a regular, non-deferred tool is never acceptable.

Placement matters here. The system message must follow a user message, so the application puts it after the `tool_result` turn. Had the last message been a paused assistant turn ending in a server-tool result, the tool change would get a 400, although a text-only system message is accepted there. The application would resume that turn first.

**Turn 10: the project list changes.** The tool's description is left untouched. Description and schema text are frozen for the whole conversation, and updating a live listing, token, date or version string in a description amounts to a re-render.

**Turn 14: the server disconnects.** The definition stays in `tools`. The application appends a system message with a `tool_removal` block under the same beta, and it answers any later call to the tool with an ordinary "not available" error.